The retry wrapper in a solar-installation company's transcript exporter backs off and resends every failed call. On one long session from an engineer's workstation, it has resent the same request a dozen times and received HTTP 400 each time.

The Compliance API on Claude Platform explains this failure in the response body. The error type is `invalid_request_error`, and `error.details.error_code` holds `transcript_page_read_limit_exceeded`, which means that this page of the session's transcript is too large to read. The identical request will keep failing, so the wrapper should stop when it sees that code.

The error comes from `GET /v1/compliance/apps/sessions/local/{session_id}/messages`, which reads local sessions (sessions that run on users' machines). If the request used `order=desc`, the exporter rereads the session oldest first. If it was already oldest first, the exporter records the session as incomplete and continues.